**We're offboarding someone. Once I remove them from our Claude organization, their Claude Tag data is deleted automatically, isn't it?**

No, removing a member from your Claude organization deletes no Claude Tag data. What changes is access: the member loses it within minutes, and Claude stops responding to them in Slack. Any routines (scheduled or run-once tasks) they set up in one-to-one direct messages are turned off.

Their account link, which connects their Slack account to their Claude account, stays stored, and so do their direct-message conversations and the notes Claude saved for them. Those remain until the Slack workspace is disconnected from Claude Tag.